**Q: I automate adding and refreshing plugin marketplaces in Claude Code. What does the JSON output look like for those commands, and are there gotchas?**

`claude plugin marketplace add`, `claude plugin marketplace remove` and `claude plugin marketplace update` take `--json` and print a single JSON object as the last stdout line. It carries `command`, `outcome` and `message`, where `command` is `marketplace-add`, `marketplace-remove` or `marketplace-update`. Two more fields appear only when relevant: `marketplace`, naming the marketplace acted on, and `failureCode`, a reason code such as `invalid_source`.

One gotcha concerns the reserved name `anthropic-plugin-directory`. With that argument, `add` and `remove` can print no result line, so check the exit code for that name instead of expecting JSON.